Preparing to launch an internal assistant, an engineering manager notices that her webhook handler crashes on its very first lookup for some notifications. Her team shares one Anthropic workspace among several API keys.

A Claude Managed Agents webhook handler should catch 404 and 403 errors on `sessions.retrieve`. The workspace webhook fires for all sessions in the workspace, yet sessions created under other API keys in that workspace aren't readable by her key, so the lookup fails for them.

The Slack quickstart in Anthropic's claude-quickstarts repository (`managed-agents/slack`) adds advice for production: use a dedicated Anthropic workspace. Each unrelated session costs one `retrieve()` call just to discard it, and a workspace containing only this agent's sessions avoids that cost.